Hannah coordinates training for an engineering department and is drawing up a study checklist for new hires who are learning MCP, the Model Context Protocol. She needs to write down how the course ends so that nobody stops a step early.

The Claude Academy course "Introduction to Model Context Protocol" closes with a part called "Assessment and wrap up". Two items belong to it. One is the quiz "Final assessment on MCP", and the other is the lesson "MCP review", which follows the quiz. The last entry in the course outline is a completion badge.

Her checklist therefore ends by telling each new hire to take "Final assessment on MCP" and then continue to "MCP review". She adds a note that the quiz is not the final item, because the review lesson and the completion badge are both listed after it.